A practice manager testing a new workflow sends one request for an estate brief and then leaves for back-to-back meetings. Her firm's client-notes system isn't linked yet. She wonders whether she'll return to a document or to a question waiting on her reply.

Under the estate-and-tax-brief skill in Anthropic's Claude for Financial Advisors plugin, she should find a document. When the CRM isn't connected, the skill tells Claude to write the brief file first, with the Since We Last Met section marked pending. Only after the file is written does Claude offer to connect the CRM or ask the advisor to summarize the last meeting manually. The skill's reasoning is that "a brief with one pending section is the deliverable, while a question with no brief behind it is a stall," and that in a single exchange the advisor may never see a file at all.